**Replacing versus adding to the server's prompt on a self-hosted runner**

To replace the server's prompt from a wrapper on a Claude Code self-hosted runner, use the `-file` form of the prompt flag. Plain text given to the flag stopped being a way to do that in 2.1.283 and was added to the server's prompt instead, a breaking change listed on December 10, 2026, in the 2.1.345 notes. The two flags involved are `--system-prompt` and `--append-system-prompt`.